"Is the money we spend on AI coding tools paying back?" A finance partner at a retailer puts this to the head of engineering, who has a chart of code output but distrusts it.

DoorDash co-founder and CTO Andy Fang addressed return on investment (ROI) in his Office Hours interview with Anthropic's Boris Cherny. He said the question is a little more straightforward for engineering than for knowledge work. Code throughput, the volume of code a team produces, is in his words "not a perfect metric and it's a gameable metric," but he considers it directionally correct in a lot of ways. He added a second argument: because the same project can get done faster with fewer people, he wants the people a company has today using AI as much as possible. By Fang's reasoning, the chart works as a directional signal, with its flaws stated openly.